**I set a session budget on our self-hosted Claude Managed Agents server and figured it always tracks Anthropic's current prices and covers how long the session runs. Correct?**

Neither assumption holds by default. Session budgets are calculated from your server's prices, and those default to Anthropic's list prices as of the release you installed, not a live figure.

You need to set your own prices in two situations:

- You want running time to count toward the budget.
- You want to use a budget with your own model ID.

Also check the unit when you enter the amount. A Managed Agents budget is expressed in cents, so "500" means $5.